A crossword-clue generator built on the Claude API is being tuned round by round against a fixed test set, and its developer needs a rule for when to give up. Her draft rule is to stop after two rounds that gain under half a point. Unchanged reruns of the eval differ by about three points.

The "until plateau" mode of the `/claude-api hillclimb` workflow corrects both halves of that rule. A plateau means that the target metric improved by less than a threshold, delta, for K consecutive rounds, with K >= 3, because two flat rounds are too few to call it. Delta must also sit above the noise floor, the score movement that the eval shows with no change at all. A threshold finer than the eval can resolve never fires honestly, so she sets delta above three points and K to 3.